**Unblocked: a context layer for coding agents**

Unblocked is a plugin listed on the Claude marketplace at claude.com/marketplace/plugins/unblocked. Its tagline is "Bring full context to every agent and AI tools," and its listing describes it as the context layer for agentic software development, meaning development in which AI agents carry out coding work.

The listing begins its argument with a gap in what such agents know. Coding agents know the code, it says, but four kinds of knowledge lie outside their view. They do not know why the code was written the way it was, which of two conflicting docs is current, what a ticket decided, or what production is doing right now. Unblocked calls this missing knowledge organizational understanding and says that it supplies it.

By Unblocked's account, it does so in three ways. First, it connects context that is scattered across code, messaging platforms, issue trackers, documentation, and product and production data. Second, it reconciles conflicts when those sources disagree with one another. Third, it enforces the permissions that a team has already set in each tool.

The stated purpose concerns how agents finish their work. According to the listing, Unblocked reasons across a team's code, conversations, issues, docs, product and production systems so that agents can complete work correctly with less human intervention. These are Unblocked's own claims about its product, as presented on its marketplace page.